The Security posture results endpoint of the Compliance API uses the same error body as the rest of that API. It returns 400 `invalid_request_error` when `anthropic-version` is missing or invalid, when the Compliance API is not enabled for the parent organization, or when the request has a query parameter. It returns 401 `authentication_error` when the key is missing, is not recognized, or is not a Compliance Access Key or Admin API key. It returns 403 `permission_error` when the key may not call the endpoint, usually because it holds neither `read:compliance_org_data` nor `read:org_audit`.